Nadia, a product manager, pastes claude.ai artifact links into Claude Code so Claude can read her prototypes. She wants to know when she'll be asked for permission, because she noticed prompts in some sessions and none in others.

Claude Code 2.1.286, released September 30, 2026, aligned this behavior. When the WebFetch tool reads a claude.ai artifact link, it asks the same questions as the Artifact tool's read. While the session's network access is on, there is no artifact prompt. While network access is off, there is one prompt per artifact, so three different artifacts mean three prompts.

The release also closed a gap around auto mode: an auto-mode yes no longer counts where only the user can answer. In those cases Nadia has to respond herself.